One question settles the environment choice in Claude Managed Agents (beta): must the agent's tools run on infrastructure you control? If so, use a self-hosted sandbox, where your own machines execute them. A developer who answers no, who isn't sure, or who is trying the product for the first time should begin with the Anthropic-run default, the cloud environment.